Once a house sells, a real-estate agent's assistant has no further use for that listing's folder of showing notes. The developer's cleanup code removes only single files and fails on folders that still have contents.

The `delete` command of the Claude API memory tool covers both. When a supported model such as `claude-opus-5-6` requests it, the application's handler removes the file, or removes the directory and everything inside it recursively:

```json
{
  "command": "delete",
  "path": "/memories/listings/elm-street"
}
```

The recommended replies are `Successfully deleted {path}` on success and `Error: The path {path} does not exist` when nothing is there. One path is off limits. The tool description tells Claude that it cannot delete the `/memories` directory itself, so the handler should reject any `delete` whose path is that memory root.